# Claude Managed Agents: the hosted model and its three building blocks

Claude Managed Agents is a hosted agent service. Anthropic operates the agent loop, the sandbox and the underlying infrastructure, and the developer's job is to define the agent. That definition comes in two parts, an agent config and an environment config, and each execution is called a session.

**The agent config** describes what the agent is. It holds four things: the tools, the skills, the model and the system prompt. An agent config is reusable, so one definition can serve many runs, and it is versioned.

**The environment config** describes where the agent works. It defines the sandbox, and it is reusable across agents. A team that builds a research agent and a reporting agent can write two agent configs and point both at the same environment config.

**The session** is one run of an agent. For each session, Managed Agents provisions a sandboxed container, and the agent's tools execute inside it. When the agent calls a tool such as `bash`, the command runs in the container that belongs to that session. The exception is a `self_hosted` environment, in which the tools execute on the developer's own worker.

The three terms differ in how long they last. The two configs are written ahead of time and used again, while the container is provisioned per session. A developer who runs the same reporting agent on Monday and again on Tuesday has one agent config, one environment config and two sessions.